**Q: Can I put any kind of proxy address in my environment for Claude Code, or is it picky about the format?**

It accepts only http or https URLs. The proxy setting comes from `HTTPS_PROXY` or `ALL_PROXY`, and when the value isn't an http or https URL, Claude Code shows:

```
The proxy setting (HTTPS_PROXY or ALL_PROXY) is not an http or https URL
```

If you see that, inspect the value of whichever variable you set and correct it to an http or https URL.

A related message is `Timed out connecting through the proxy`. Claude Code treats that one as a proxy configuration issue too, so your proxy setup is the place to investigate for both.